An agency running Claude Desktop on Claude for Government alongside Claude Code's own device-managed settings faces two cases. If the organization's Claude Code settings reach Code sessions, they replace policy like hooks and permission rules from the managed settings, except keys Claude Code reads from every admin source; the restrictions Claude Desktop applies as managed policy hold too, except where overridden. If they don't reach, the survival of those restrictions, sandbox included, depends on the managed settings' `parentSettingsBehavior` value.